**I already call `GET /users/{userId}/tsp` in our Zoom integration. How do I add another TSP account for that user, or change one later?**

The call you already make lists the user's TSP accounts and has the operation ID `userTSPs`. To add an account, send POST to the same path, `/users/{userId}/tsp`, which is `userTSPCreate`. Work on a single TSP account happens at `/users/{userId}/tsp/{tspId}`: GET fetches it (`userTSP`), PATCH updates it (`userTSPUpdate`), and DELETE removes it (`userTSPDelete`). These Zoom Meetings API operations are listed under the TSP tag in the Meetings reference of the Zoom plugin for Claude, in anthropics/knowledge-work-plugins.